**Script replay in the Fusion add-in**

The Fusion add-in can hold on to an earlier script and append it to every later call until Fusion restarts, according to the CAD adapter reference in the Claude for Manufacturing plugin. It shows up in two ways: geometry nobody asked for appears on a write, and read-only calls fail with "cannot modify." No fix exists from the script side, so the reference tells Claude to stop and ask the user to restart Fusion.